If no Cowork (local mode) task will start in Claude Desktop on a managed computer, one possible cause is a provider list in Claude Code's managed settings that omits `anthropic`. The key to inspect is `allowedProviders`; having `anthropic` among its entries lets tasks start normally. Look in the computer's own `managed-settings.json` file or Claude Code device policy, because server-managed settings never reach Cowork tasks. The key has no effect on Cowork where `requireCoworkFullVmSandbox` is `true` in the Claude Desktop policy.